A paralegal maintains the list of withheld documents for a contract dispute. One row is a sales spreadsheet attached to an email, and she worries that running a review will quietly change her list before the supervising lawyer has seen it.

The privilege-log-review skill in the claude-for-legal litigation-legal plugin tells Claude not to strip a privilege designation from the log based on its own assessment. When an entry looks confidently not privileged, it gets a ❌ mark, which is a recommendation recorded for the attorney and not an action taken against the log. The spreadsheet would appear in the output table headed "Recommend remove designation (attorney confirms before stripping)" with its entry number, Bates number and reason. The designation stays on her log until the attorney removes it.